**Webhook failure on a rejected Inference hooks file frame**

A webhook failure in Inference hooks (Claude Enterprise) is anything other than HTTP 200 with a parseable verdict from the AI security server. A rejected file frame, the request for an upload under the beta file checks, is such a failure, and an HTTP `413` is a failure like any other. Many servers' default body size limits are far lower than frames need. Under the **Allow the request** failure handling option, the file proceeds uninspected. Outside shadow mode, these failures count toward the circuit breaker, and a trip stops prompt checks too.